**`managed-agents-2026-04-01` on Get Session Resource**

`managed-agents-2026-04-01` is the `anthropic-beta` value that the example requests for the Claude API's Get Session Resource endpoint send. That beta endpoint retrieves one resource of a Managed Agents session. The examples pair the beta value with version `2026-10-21`:

```bash
-H 'anthropic-version: 2026-10-21' \
-H 'anthropic-beta: managed-agents-2026-04-01'
```

The same pair appears in the direct Claude API, Claude Platform on AWS and Google Cloud (Anthropic managed) examples.